A freelance developer named Tomasz has a rough idea for a Zoom app for a yoga studio. He has installed the partner-built Zoom plugin for Claude from Anthropic's anthropics/knowledge-work-plugins repository, and he wonders whether to open its material on event notifications first.

The plugin's `setup-zoom-webhooks` skill answers this about itself. It calls itself background reference for Zoom event delivery over HTTP, and it tells Claude: "Prefer workflow skills first, then use this file for verification, subscription, and delivery details." The workflow skills are the plugin's slash workflows, such as `/start`, which takes a Zoom app idea and routes it to the right product and build path. Tomasz therefore begins with a workflow like `/start`. The webhook reference comes in afterwards, once he needs specifics on verifying, subscribing to or delivering events.